Mei is an architect whose firm is bringing everyone's Claude accounts under the company. She has a personal Max plan with an unspent prepaid balance for working past her limits, and she wonders if the move will wipe it out.

That balance is Claude usage credits, which are normally non-refundable. Credits bought directly from Anthropic are refunded in these situations: when she upgrades to Team in place, when she moves her personal account to an organization (for example, with Bring what you can), when she closes the account with Start fresh, or when the account closes at a domain claim deadline. If Mei bought her credits directly from Anthropic and moves her account to the firm's organization, those credits are refunded. Credits she has already used are never refunded.